Anthropic Interviewer participants may hear from Anthropic after their session ends. For sessions of this research survey tool completed on or after September 29, 2026, Anthropic may contact a participant about their transcript. It may also get in touch to share published findings or insights from research interviews the person took part in. The tool runs on consumer products such as Claude Free, Pro, and Max.